Arjun maintains a web app written in React, and his teammate looks after a Python service. Both want to know if a code generator for adding support chat will work with their stacks, and what to type to start it. The Install Messenger skill in the Intercom plugin for Claude Code supports React, Next.js, Vue, Angular, Node.js, Python, PHP, Ruby and more, so both stacks are on the list. The skill is invoked with `/intercom:install-messenger` followed by the chosen framework. For Arjun's app, the command is:

```
/intercom:install-messenger react
```

Running it scaffolds a secure integration of the Intercom Messenger, Intercom's chat widget, for the framework named after the command.